Exact location is a setting on the page of a custom widget in Claude for iOS (beta on Pro, Max, and Ultra). Turning it on gives the widget the user's exact location; by default, the location is rounded to about one kilometer. A widget that uses location can send it to Claude and to the sites that the user allowed, even while the Claude app is closed.